Docker is the isolation layer in Anthropic's reference implementation of Claude's computer use tool. The whole computing environment runs inside one Docker container: the virtual display, the Linux desktop, the preinstalled applications, the tool implementations and the agent loop. The reason is security and isolation. Port mappings on the container let a person view the environment and interact with it. The implementation, including its Dockerfile, is in the `computer-use-demo` directory of the `anthropics/claude-quickstarts` GitHub repository.